A harness (the code that executes a Claude API agent's tool calls) has to run bash commands one after another, because it cannot tell whether a given command string is a `grep` that is safe in parallel or a `git push` that is not. Parallel scheduling becomes possible when read-only actions get their own tools. Dedicated `glob` and `grep` tools can carry a parallel-safe marking.